Someone who runs Claude Code from a Claude Pro account and wants to know how personal data is handled in training should read the consumer explanation, because Claude Code use by Free, Pro and Max accounts counts as consumer use. A customer of Claude for Work or the Anthropic API needs the different article written for commercial products. The consumer one appears in Anthropic's Privacy Center under the title "How Do You Use Personal Data in Model Training?"